More helper agents tend to get launched after a harness moves to Claude Opus 5, since this model hands off work more readily than earlier ones did. For large, independent tracks of work that is worthwhile. For small jobs it multiplies both the bill and the wait. A developer can respond by describing in the prompt which situations justify delegation, or by setting fixed limits on the number of agents that may start. These are the two methods of controlling subagent spawning: prompt guidance and deterministic caps.